**Q: Our Claude API limits are too low for an upcoming launch. Are we stuck waiting until our tier goes up?**

Waiting isn't the only route, because an organization can ask for higher Claude API limits. The Claude API documentation explains how under the heading "Requesting higher limits". Usage tiers, the levels that carry each organization's limits, are assigned automatically and can rise over time, but the request process is there as well. Before you ask, it helps to know your current numbers. The Claude Console lists per-minute rate limits at `https://platform.claude.com/spending/rate-limits` and the monthly spend limits at `https://platform.claude.com/spending/spend-limits`.